**The Design plugin for Claude Cowork**

The Design plugin adds a set of ready-made skills to Claude Cowork. They cover four areas: research synthesis, handoff specs, design critique and accessibility review. For synthesizing user interviews, the plugin is a starting point and not a requirement. When an admin manages plugins and Design isn't available yet, skip it, because a plain prompt asking Claude to synthesize the transcripts works without the plugin.